Mei is wiring up a helpdesk button that shows whether staff have asked for a given integration. She tried putting the integration's display name into the URL, and she now wonders which identifier actually belongs there.

The Get Connector Request endpoint of the Claude API takes one path parameter, `directory_connector_id`, in `GET /v1/organizations/connector_requests/{directory_connector_id}`. Its value is the ID of the connector's listing in the connector directory, a string prefixed `mcpd_`. It is the same ID that appears as `directory_connector.id` on Connector Requests and on Connector Request Blocks, so Mei can copy it from either kind of object. A Connector Request has no ID of its own, which is why the directory listing's ID addresses it.

The endpoint is part of the beta Connectors API for Claude Enterprise organizations only, and every call needs the header `anthropic-beta: ce-connectors-2026-09-16`.